A mirror service at an engineering firm fetches every build of every plugin each hour, in case something changed. Those repeat fetches bring nothing new. In the Plugins API, available to Claude Enterprise organizations, a version's files never change, and each call to `GET /v1/organizations/plugins/{plugin_id}/versions/{version}/content` counts toward the limit on read requests. Download each version only once.

To spot missing versions, watch two fields on the plugin: `served_version_id` (the version members are served) and `latest_version_id` (the newest one). Whenever either value is new to the mirror, list the plugin's versions and download only the IDs it lacks. The Python listing call, with scope `read:plugins`:

```python
client = anthropic.Anthropic()

versions = client.organization.plugins.versions.list(
    "plugin_01Hq3vX8kZcN2mB7pR4tY9wL", limit=50
)

for version in versions:
    print(f"{version.id}: {version.manifest_version}")
```